**`(HTTP 407)` at runner start with the self-hosted Agent Proxy**

`(HTTP 407)` in an error that names the Agent Proxy can appear when a Claude Code self-hosted runner exits at start. Update every copy of the proxy. Check that the secret the runner starts with is current and that the Agent Proxy key is for the same environment. If the failure continues, contact your Anthropic account team. The error suggests opting out, but consider direct registration's risk first: it needs direct Anthropic API access, which lets sessions reach the API without the proxy.